A request count that climbs while your cost stays flat is the normal picture for a customer who has left their API key for Linked billing, a beta feature of Claude Platform OAuth. The customer pays for those requests, so they contribute zero to **Your spend**. They still show up under **Requests** on that customer's profile, which you can see on the Claude Console's User profiles page at platform.claude.com/customers/user-profiles.